**Am I right that Windmill HR in Claude only lets me read feedback, not give or ask for it?**

No, it works in both directions. Through the Windmill HR connector for Claude you can give feedback and shoutouts, request feedback about anyone on your team, and query everything that has been shared. A prompt suggested in the listing covers the reading side: "Summarize the feedback Sarah received this quarter." For writing and requesting, the connector's tool list includes `feedback_create` and `feedback_requests_create`. All of this access respects your role and permissions in Windmill.